`sandbox.filesystem.allowRead` is a Claude Code sandbox setting that re-opens reading inside a region that is otherwise closed to sandboxed Bash commands, either because `sandbox.filesystem.denyRead` blocks it or because it is hidden by default. It can go in any settings file: user, project, local or managed. Its companion, `sandbox.filesystem.allowManagedReadPathsOnly`, causes `allowRead` entries to be honored only from managed settings, which are the settings an organization deploys. That companion key is itself managed-only.